`BetaManagedAgentsActor` is a type in Anthropic's beta API for memory stores that identifies who performed an operation. It takes one of four forms, covering a session, an API actor, a user or a service account. The definition reads:

```
BetaManagedAgentsActor = BetaManagedAgentsSessionActor or BetaManagedAgentsAPIActor or BetaManagedAgentsUserActor or BetaManagedAgentsServiceAccountActor
```